A maintainer in the Model Context Protocol (MCP) project has been asked to represent his working group on a colleague's design proposal. He agrees, then asks what the job involves beyond having his name on the document.

The role is the sponsor of a Specification Enhancement Proposal (SEP), and it carries responsibility for the SEP's status, its labels and the tracking of its implementation. In practice he reviews the proposal and requests changes, presents it together with the author, and brings it to the Core Maintainers for review. After acceptance he verifies the Final artifacts, such as the specification prose, changelog entry and reference implementation. He also makes the workflow's status changes as the SEP moves from `draft` to `in-review` and onward.